**Q: Claude Code is showing me "Select login method" and I don't have a personal subscription. Which one do I pick for my company's org?**

For an organization that is managed from the Enterprise Admin Console, look for **Your organization** in the list first, and select it if it's there. If the **Select login method** screen doesn't list it, select **Claude account with subscription**, which is the fallback for reaching your company's organization. After either choice, you continue in the browser, where you select your organization again. Your administrator's sign-in instructions should give the name of the organization to select.